Joining model names for every rate limit group needs a guard, since some groups from the Claude Rate Limits API have `null` where the model list would be. Anthropic's Python SDK examples check before joining and fall back to an empty string:

```python
for entry in client.organization.rate_limits.list():
    models = f" ({', '.join(entry.models)})" if entry.models else ""
    print(f"{entry.group.type}{models}")
```

Here `client` is `anthropic.Anthropic()` with Admin API credentials. The entry that takes the empty branch in the sample organization response has no `display_name` and one limiter, `enqueued_batch_requests`. Its group type is `batch`.